# One run of the Daily brief agent, in order

The Daily brief quickstart in anthropics/claude-quickstarts keeps its run steps in the body of `agents/daily-brief/agent.md`. That file instructs the agent, which runs on Claude Managed Agents, to follow this sequence.

1. **Preferences.** Read `preferences.md` fresh. If it says stop, the run stops there.
2. **State.** Read `bookmarks.json` (the point where each source was last read), `ledger.md` (the items already reported), `notes.md` and the record of the last run.
3. **Sources.** Read each source starting ten minutes before its bookmark. When a source fails, its bookmark stays where it was and the brief names it as unreadable.
4. **Selection.** Give an item a line only if the user would act on it today.
5. **Verification.** Check every item against its live source just before posting.
6. **Writing.** Keep the brief inside the length cap, and use one line for gaps.
7. **Posting.** Look for today's edition first, then post. Read Slack's response body and count the brief as posted only when it contains `"ok": true` and a `ts`.
8. **Recording.** Move the bookmarks, add lines to the ledger, and write the run record to `runs/<date>.md`.

Step 8 depends on step 7. The instructions place the bookmark moves, the ledger lines and the run record after Slack's confirmation, so the files read in step 2 of the next run are updated only once the post has been confirmed.